Pinning the previous image is the proposed response when failures hit every pipeline at once after a runner-image or shared-dependency update, because that pairing usually signals a regression in the environment and not in the tests. Reverting a filter change, then confirming that the executed-test count recovers, is proposed when fewer tests ran after a skip/filter config or flag changed, since the filter is probably over-matching and silently skipping tests. Both pairings are fictional example rows in the correlation table of the test-failures reference in Anthropic's On-Call Kit.